**Q: What did Smartsheet say comes next for its Claude work?**

Smartsheet named three efforts in Anthropic's case study on its early 2026 deployment. It was expanding its MCP server, which connects Claude to Smartsheet, toward parity with what users can do inside the product. It was growing its internal connector ecosystem from five to more than 20. Its engineers were also continuing to deepen agent-first workflows across 52 teams.

Ravi Soin, Chief Information & Security Officer, stated the goal: "The endgame is simple: every corporate system, reachable through Claude. MCP is how we get there." Parity and the 20-plus connectors were targets in progress, not finished results.